A developer building an internal help-desk bot opens each conversation by creating a session and passing the employee's question in the same call. Nothing from S3 is attached. Sometimes the call takes a while, and once it failed outright, although a teammate whose sessions mount S3 folders had told him creation never waits.

Both observations match Claude Managed Agents on Amazon Bedrock (beta). In a session with no S3 resource and no S3 skills folder, a `POST /anthropic/v1/sessions` request that includes `initial_events` (user messages sent at creation) can wait for the sandbox and can fail if the sandbox does not start. His code has to handle that failure on the create call itself. The teammate's sessions have an `s3_mount` or `s3_object` resource, where the request does not wait and the session is created even if the sandbox does not start.